The `pptx-author` skill in Anthropic's financial-services repository, which builds PowerPoint files in headless managed-agent sessions, has a conditional rule on templates. Claude is told to use the firm template when one is mounted at `./templates/`, and to use default layouts otherwise. The skill's `python-pptx` example shows both cases:

```python
prs = Presentation("./templates/firm-template.pptx")  # if a template is provided
# or: prs = Presentation()
```